`event.asAgentToolUse()` and `event.asAgentMcpToolUse()` return the two kinds of tool-use event in a Claude Managed Agents stream read with the Anthropic Java SDK. The first also exposes the tool's `name()`. A stream loop tests both for the `ASK` evaluated permission, meaning paused for a decision, and answers either with one event type, `BetaManagedAgentsUserToolConfirmationEventParams`. Below, `confirm` sends that event and `approve` makes the decision. The developer writes both.

```java
var ask = Optional.of(BetaManagedAgentsAgentEvaluatedPermission.ASK);
if (event.isAgentToolUse()) {
    var call = event.asAgentToolUse();
    if (call.evaluatedPermission().equals(ask)) confirm.accept(call.id(), approve(event));
} else if (event.isAgentMcpToolUse()) {
    var call = event.asAgentMcpToolUse();
    if (call.evaluatedPermission().equals(ask)) confirm.accept(call.id(), approve(event));
}
```